An engineering lead is deciding which parts of a new product her team should still do by hand now that an AI tool can write much of the code. Idriss Benguezzou and Adam Hnaien, who built the factory-monitoring system ARIA at the Built with Opus 4.7 Claude Code hackathon, offer one split. Both estimate that Claude Code wrote about 80% of the raw lines, while they made domain logic and design decisions by hand. Idriss handled threshold evaluation, the KB (knowledge base) schema and anomaly detection because, he says, "you can't prompt your way to knowing what a maintenance technician actually looks at." Adam took on UX, visual language and ARIA's constellation concept because, he says, "you can't prompt your way to taste."